Gardeners chatting with a planting-calendar bot see Claude Opus 5.6 look up frost dates, then soil data, then answer. The developer wants live output for every step and also a complete record of each reply, and has been gluing fragments together in a string buffer.

The Python tool runner of the Claude API, found in the beta namespace, already provides both. Called with `stream=True`, the runner yields one stream per turn. The code reads each stream event by event, and `get_final_message()` on that stream returns the accumulated message for the turn.

```python
runner = client.beta.messages.tool_runner(..., stream=True)

for stream in runner:          # one stream per turn
    for event in stream:       # events as they arrive
        print(event.type)
    message = stream.get_final_message()
```

The outer loop advances turn by turn and the inner loop drives the display, so the string buffer can be deleted.